A team building a native mobile app for hiking routes wants a "Continue with Claude" button, but the screen has no HTML or CSS. One developer suggests cropping the logo out of a website screenshot.

For a Claude button built without HTML, as in a mobile or desktop app, Claude Platform OAuth (beta) provides the logo as a file, `claude-logo.svg`. The native button takes the same colors and sizes as the web one. The light version, for example, has a `#FFFFFF` background, `#141413` text, and at 14-pixel text a 40-pixel height with a 20 by 20 pixel logo. If the team resizes it, the dimensions scale together, except the border and the focus outline.

The logo must also be hidden from screen readers, since the button's words already name it. The web markup does this with `aria-hidden="true"` on the SVG, and the app needs the same result.